**Q: My understanding is that the Digits plugin for Claude is question-and-answer only, so I'd still have to build my weekly cash update by hand. Is that right?**

No. The Digits listing in the Claude plugin marketplace describes two uses: asking Claude questions about your finances, and configuring Claude to automate recurring tasks. The examples of recurring tasks it gives are weekly cash summaries, burn rate alerts and board-ready reports, so a weekly cash update is one of the named cases. The listing's wording is that you "configure Claude" for these tasks, so the automation is something you set up, drawing on the Digits financials that the plugin feeds to Claude.